**Q: After Claude Code compacts a long conversation, I want to remind it what we were working on. PostCompact is obviously the hook for that, isn't it?**

It looks that way, but no. Compaction is when Claude condenses a long conversation and drops a lot of detail. PreCompact fires before it and PostCompact fires after it, yet PostCompact is the wrong choice for re-injecting context. Use a SessionStart hook with the `compact` matcher, because that hook's output actually gets back into the conversation. This example lists your uncommitted changes after each compaction:

```json
{
  "hooks": {
    "SessionStart": [
      {
        "matcher": "compact",
        "hooks": [{ "type": "command", "command": "git status --short" }]
      }
    ]
  }
}
```

The printed text goes into context, so Claude picks up where it left off.